A hobbyist who maintains a small open-source project has built a custom workflow on the Claude Code Base Action, the GitHub Action for running Claude Code in GitHub Actions. He hits a bug, writes a fix, and wants to send both the report and the patch to the maintainers. He has the Base Action's own repository open in his browser.

That repository is the wrong destination. It is an automated mirror of the `base-action` directory of anthropics/claude-code-action, and its disclaimer reads: "Do not submit PRs or issues to this repository." Contributions belong in the main repository instead.

He files the bug at https://github.com/anthropics/claude-code-action/issues and opens his pull request at https://github.com/anthropics/claude-code-action/pulls. For documentation, the disclaimer sends readers to the main repository's README at https://github.com/anthropics/claude-code-action#readme.